**ACME Tickets, the entertainment example in anthropics/commerce-agents**

ACME Tickets is the entertainment demo in the GitHub repository anthropics/commerce-agents, kept under `examples/entertainment/`. It runs both of the repository's agents, the storefront agent for ticket buyers and the merchant portal agent for the seller, over one shared ticketing engine. It is one of four vertical demos in the repository, alongside `retail/` (ACME), `travel/` (ACME Travel) and `telecom/` (ACME Mobile).